**`/plan`, `/model` and `/effort` in Claude Code**

Three Claude Code commands shape how work is done during a task. `/plan` has Claude write a plan, and it is meant to be run before a large change. `/model` changes which model the session is using. `/effort` adjusts how much reasoning that model applies. The last two control separate things: one picks the model, the other sets its amount of reasoning.